Transcribing an offline archive with Zoom RTMS, or handling live in-meeting media with Zoom Scribe, is a sign that the wrong product was selected. The deciding question is whether the media is live or stored. "Common Drift and Breaks", the Scribe troubleshooting guide in the partner-built Zoom plugin of anthropics/knowledge-work-plugins, sends live meeting media to `rtms` and sends file or storage transcription to `scribe`.